**Where the Claude Console shows monthly API credits**

Settings > Billing in the Claude Console is the page where monthly API credits for Claude Max, Ultra, and Team plans can be seen. The organization to open is the Console organization linked to the plan. All credits appear on that page, with the amount and expiry date of each.